A developer who wants the fastest deploy path for a remote MCP (Model Context Protocol) server is pointed to a Workers-native scaffold, kept in `references/deploy-cloudflare-workers.md`. One who wants a portable starting point gets a minimal remote server written in both the TypeScript SDK and FastMCP, found in `references/remote-http-scaffold.md`. "Fastest" is the description given by the `build-mcp-server` skill, which ships both files as part of the `mcp-server-dev` plugin in Anthropic's `claude-plugins-official` repository.